**My Skill folder is finished: `SKILL.md` plus a couple of templates. I'm on the Max plan. What format does claude.ai accept, and is anything else required?**

Upload it as a zip file, which is the format claude.ai uses for custom Agent Skills (Skills that you build yourself, as opposed to Anthropic's pre-built ones).

Two conditions apply. The first is your plan: custom Skills on claude.ai are available on Pro, Max, Ultra, Team and Enterprise, so Max qualifies. The second is that code execution must be enabled, and this holds on every one of those plans. Once the Skill is available, Claude uses it automatically when it is relevant to your request.